Rejected, then active, then accepted: those are the three outcomes that a test of a Zoom RTMS pipeline should produce. The pipeline refuses media that arrives ahead of the lifecycle start event, becomes active when that event comes in, and takes in media that arrives afterward. The partner-built Zoom plugin for Claude lists these results under mock/media probes in its RTMS 5-Minute Preflight Runbook, stored at `skills/rtms/RUNBOOK.md`.